# Decision guide: effort, a lower tier, an advisor or a subagent on the Claude API

Three patterns of spend point toward three different ways of assigning work to Claude models.

| What the traffic looks like | Lever | Reason to hold back |
|---|---|---|
| Thinking and tool calls dominate, and the eval has headroom | Lower `effort`, and only later change the model | Each step trades away capability |
| Most cases are routine and a few are hard | Advisor tool on a cheaper driver model | No cheap signal gates the consult |
| One self-contained step produces bulky intermediates | Subagent, optionally on a cheaper model | The deciding model needs those intermediates |

**First row.** Headroom means that the eval score sits above the required quality bar. The moves have a fixed order: reduce `effort`, check for a newer model in the same tier, then drop a tier and sweep `effort` again on the new model. Take one notch at a time and test each against the eval.

**Second row.** The driver is the cheaper model that handles the traffic, and it consults the advisor on difficult cases. Without an inexpensive signal for triggering that consult, the driver is left to spot hard cases by itself, which is the weak point of the pattern.

**Third row.** Ask whether the final judgment can be made from the step's result alone. If good judgment depends on the intermediate context, keep the step with the deciding model.

To choose among the configurations that these levers produce, plot each one's score against its cost per task. The cutover to production is decided from the Pareto frontier, the candidates that cannot be bettered on cost or score without giving up the other.